**Retrospective: we counted two kinds of loss as one**

Our research agent runs on Claude Fable 5.2 through the Claude API. That model has preserved thinking: the API checks each replayed `thinking` block against the conversation before it, and a separate check decides whether the current model can read the block. Our first migration report mixed the two checks, and this is how we repaired it.

The opening had skipped its assumptions. We added scope, traffic classes, platform and model, enforcement status and quality bar as the first section. The baseline came second, giving the share of conversations with a break, the median and range of the turn where they first broke, and the replayed-thinking coverage of our test slice.

Our findings table had four columns and needed seven:

```text
Pattern | Site (file:line) | Traffic class | Deliberate? | Conversations affected | First-break turn | Reasoning lost (turns)
```

We captioned it "ranked by reasoning lost" and kept it for history edits, such as our trimming of old tool results.

One row did not belong there. Our fallback logic sent some conversations to a model unable to read their thinking, which showed up as `model_binding_mismatch`. No history had been rewritten in those cases. They moved to "Reasoning lost by routing", where we identified the conversations, counted the turns affected and recommended a routing decision.

Finally, we split a combined patch so that each diff under "Changes" dealt with one cause. We numbered the diffs in the sequence we applied them, put before-and-after break share on each, and tagged them from the three allowed labels: *applied and measured*, *proposed* and *needs an eval*.